If you find no effort levels while creating a Claude Code cloud scheduled task (research preview, previously a routine), check which model option is selected. **Default** has none, and levels appear only for a model that offers them. With such a model, the current level is displayed under **Effort**, where another can be picked. Both the effort level and the model that serves all of the task's runs are chosen in the prompt input's model selector.